To build a per-client usage screen, a developer of a customer-feedback summarizer dumps a Claude API response and searches it for a payer field. There is none.

Linked billing (beta) charges a request to a customer's Claude organization when `bill_to` is `"user_profile"`, but a successful billed request returns a normal response, and no response says who paid. Record it yourself when sending. This Python SDK example calls Claude Opus 5.6:

```python
client = anthropic.Anthropic()
profile_id = "uprof_01HV9Z"

logging.info("bill_to=user_profile profile=%s", profile_id)
message = client.beta.messages.create(
    model="claude-opus-5-6",
    max_tokens=1024,
    messages=[{"role": "user", "content": "Summarize this feedback"}],
    betas=["user-profiles-billing-2026-10-01"],
    user_profile_id=profile_id,
    billing_policy={"type": "billing_policy", "bill_to": "user_profile"},
)
```

The Claude Console offers a cross-check: your User profiles page counts the request under **Requests** and **Tokens** but not **Your spend**. It updates about once an hour, though a request can take a few hours to appear.